**Onboarding letter: how our transit help desk gets sourced answers from Claude**

Welcome to the team. Our help desk answers riders with `claude-opus-5-6`, called through the Messages API from the Python SDK, and this letter covers the part you will edit first.

Fare rules are fetched from our index before we call Claude, so we define no search tool. The rules travel in the user message as `search_result` blocks, which give Claude text plus a `source` and `title` to cite, and a single request brings back the cited reply. This shortcut belongs to the Messages API. Managed Agents takes `search_result` blocks inside tool results only.

Here is the function that builds the message content:

```python
from anthropic.types import TextBlockParam, SearchResultBlockParam


def build_content(rules, question):
    blocks = [
        SearchResultBlockParam(
            type="search_result",
            source=rule["id"],
            title=rule["name"],
            content=[TextBlockParam(type="text", text=p) for p in rule["paragraphs"]],
            citations={"enabled": True},
        )
        for rule in rules
    ]
    blocks.append(TextBlockParam(type="text", text=question))
    return blocks
```

The returned list becomes the `content` of a `"user"` message passed to `client.messages.create`. Notice that it holds two block types side by side: the results, each with its own metadata, and then the rider's question. `SearchResultBlockParam` makes the results, while `TextBlockParam` makes both the paragraphs inside them and the question. Citations are off unless enabled, and every result in a request needs the same setting.

Please keep the one-block-per-paragraph split. A text block is the smallest unit Claude can cite, so the way we divide `content` decides how precise the citations are. Smaller blocks give finer ones. Each `text` value must be a non-empty string, so filter out blank paragraphs upstream.